One tool, `generate_website`, makes up the entire tool list of a Claude marketplace plugin for creating websites with AI. The name is written in lowercase, with an underscore joining the two words. The plugin that lists it is B12 Website Generator, powered by B12, whose page is at claude.com/marketplace/plugins/b12-website-generator.